**Q: When I update a credential in a vault through the Claude API, what comes back? Just a status code, or something I can use?**

You get something usable. A successful call to Update a Credential, `POST /v1/vaults/{vault_id}/credentials/{credential_id}`, returns HTTP 200 with the updated credential as a `BetaManagedAgentsCredential` object. This is a beta endpoint, called with the header `anthropic-beta: managed-agents-2026-04-01`. Here is an example response for a static bearer credential:

```json
{
  "id": "vcrd_011CZkZEMt8gZan2iYPQfSkw",
  "archived_at": null,
  "auth": {
    "mcp_server_url": "https://example-server.modelcontextprotocol.io/sse",
    "type": "static_bearer"
  },
  "created_at": "2026-03-15T10:00:00Z",
  "metadata": {
    "environment": "production"
  },
  "type": "vault_credential",
  "updated_at": "2026-03-15T10:00:00Z",
  "vault_id": "vlt_011CZkZDLs7fYzm1hXNPeRjv",
  "display_name": "Example credential"
}
```

That example has nine top-level fields: `id`, `archived_at`, `auth`, `created_at`, `metadata`, `type`, `updated_at`, `vault_id` and `display_name`. Sensitive fields, such as the stored token, are never returned.